Claude for Financial Advisors launched with a path for firms that did not yet have an Enterprise license. Anthropic's announcement, originally published September 14, 2026, said such firms could request a license through a form, after which an Anthropic team member would reach out with next steps. It also said that firms requesting a new license before the end of September 2026 would receive a one-time usage credit to help them get started with the plugin.